Version 0.4 is the manifest version used when Anthropic's build-mcpb skill, in the mcp-server-dev plugin, illustrates how to describe a bundled local MCP server. The schema it points to is `https://raw.githubusercontent.com/anthropics/mcpb/main/schemas/mcpb-manifest-v0.4.schema.json`. Identity comes from `name`, `version`, `description` and `author`; launch details sit under `server`; and `user_config` and `compatibility` round out the top level. Together these make up the skill's sample MCPB manifest, whose `server` block begins like this before its `mcp_config`:

```json
"server": {
  "type": "node",
  "entry_point": "server/index.js"
}
```